The network team at a port authority has asked Omar, the tenant administrator, to have an additional header travel with every request that the Excel, Word, and PowerPoint add-in sends to Claude. He wants to set it once for everyone. Claude for Government provides **Request headers (Claude for Microsoft 365)**, under **Sessions and access** on the **Config** page in the admin portal. It holds extra headers that Claude for Microsoft 365 sends with each request to Claude, and by default there are none.

Omar enters the header there and saves it. Headers are hidden after they are saved, so he keeps his own note of what he entered. Each member's add-in receives the headers. The setting applies to Claude for Microsoft 365, not to Claude Desktop or Claude Code.